**We can't stop editing earlier turns yet. What's the escape hatch on the Messages API for Claude Fable 5.2, and what does it cost?**

Set `thinking.block_binding.prefix_mismatch_behavior` to `"drop_block"`. The control is in beta and uses the `thinking-binding-controls-2026-08-01` header. With it, the Messages API drops the thinking blocks that your edit invalidated, where by default it would reject the request.

The price is potential extra output. In Anthropic's testing with earlier thinking dropped on every turn, Claude Fable 5.2 did its thinking again and consumed more output tokens. That scenario is the worst case. Your increase depends on how frequently the harness changes earlier turns, so measure output tokens on your own tasks before depending on `"drop_block"`.